**Q: The Text-to-SQL with Claude guide in the Claude Cookbooks is just a single notebook with no evaluation code, right?**

No, the notebook is one of three parts. The `capabilities/text_to_sql` folder of Anthropic's claude-cookbooks GitHub repository, which holds this guide to generating SQL queries from natural language, contains the following:

- `guide.ipynb` is the main tutorial notebook.
- `data/` holds the data files used for examples and testing.
- `evaluation/` holds the evaluation scripts, which use Promptfoo.

The evaluation has its own instructions, kept in a separate file. To run the Promptfoo scripts, read `evaluation/README.md` inside the guide's folder.